Hampton Roads, a region of Virginia, is the area whose local resources are included in a pilot-stage Claude connector for military and veteran families. Alongside those local listings, the connector also holds programs that work from anywhere. That connector, which its Claude marketplace listing describes as currently in pilot, is Military and Veteran Family Assistant.